**I have a shell script that calls Claude through the `ant` CLI. Is there a separate subcommand for streamed output?**

You keep the same command and add a flag. `ant messages create`, which sends a Claude Messages API request, streams its response when you pass `--stream`:

```bash
ant messages create --stream \
  --model claude-opus-5-6 \
  --max-tokens 1024 \
  --message '{role: user, content: "Hello"}'
```

The other options stay as they are in a non-streaming call. `--model` names the model (Claude Opus 5.6 in this example), `--max-tokens` sets the output limit, and `--message` supplies the user's message. With the flag present, the response is delivered incrementally instead of all at once.